Get Cost Report, in the Claude API beta reference, returns what an organization has spent on the Claude API. The costs are expressed in USD and aggregated into daily buckets. The endpoint is marked [Legacy] and answers GET requests at the path below.

```
GET /v1/organizations/cost_report
```